**Q: What's the real difference between Claude typing into a field and "setting" it in the browser use tool? They sound like the same thing to me.**

They differ in how the field is chosen and what can go in it. In `browser_toolset_20260801`, `type` enters its `text` as a literal string wherever focus currently is; it has no target input. `form_input` names a form element by reference and sets that element's `value` directly.

The `value` for `form_input` can be a `string`, a `number`, or a `boolean`. A checkbox takes a `boolean`. A select takes either an option's value or the option's visible text, so your executor, which performs these calls in your browser, should be able to match on both.